The Managed Agents API offers async tools on three platforms, and the status is Beta on each. Claude Platform on AWS supports the feature with 11 models. The Claude API and Claude Models on Google Cloud (Anthropic managed) support it with 14 models each, and their lists are identical. With async tools, an agent in Claude Managed Agents can respond to messages while its tool calls are still running.